Kwame, a network engineer, has to script adding, changing and removing peered numbers in Zoom, and he also needs the view meant for a provider.

The Cloud Peering Provider Exchange tag of the Zoom Number Management API covers this with five operations, as listed in the Zoom plugin of Anthropic's `anthropics/knowledge-work-plugins` repository. Four share one path, and the HTTP method picks the action:

```
GET    /number_management/peering_numbers          listPeeringPhoneNumbers
POST   /number_management/peering_numbers          addPeeringPhoneNumbers
PATCH  /number_management/peering_numbers          updatePeeringPhoneNumbers
DELETE /number_management/peering_numbers          deletePeeringPhoneNumbers
GET    /number_management/carrier/peering_numbers  Listpeeringphonenumbersforprovider
```

GET lists peering phone numbers, POST adds them, PATCH updates them and DELETE removes them. The fifth operation has an extra `carrier` segment and lists peering phone numbers for a provider. Kwame prefixes each path with `https://api.zoom.us/v2`.